The TinyFish plugin for Claude is meant, according to its marketplace listing, for web and browser automation on real websites. The listing says it can navigate pages, click through multi-step workflows, and log in to websites and account portals. It also covers filling out and submitting web forms, online applications and job applications, along with extracting structured data that only appears after real page interaction.